**Anatomy of a Security posture attestation**

On the Security posture page in claude.ai, a person can attest to a security control, meaning they record how their organization stands on it. Anthropic stores the latest attestation for each control, and it divides that record into two parts called the fields and the comment.

The fields are the structured part. They include the control itself and the value chosen, which is one of Completed, Accepted risk, or Failed. They also hold the time the attestation was made, its end date if it has one, and the account of the person who attested. In some cases the fields carry one more item: a copy of the current value of an automatic or information-only control, captured at the moment the person attested.

The comment is the written part. The Security posture page can pose a question during attestation, and the answer saved with the attestation becomes its comment.

Both parts follow the same basic storage rule. Anthropic holds the fields and the comment until someone clears the attestation, or until Anthropic deletes them together with the organization.

The division matters because some events and settings treat the two parts differently. Customer-managed encryption keys (CMEK) are one example. In an organization that uses CMEK, the comment is stored encrypted with the organization's key, while the fields are stored without being encrypted with that key. An administrator describing an attestation's handling under CMEK therefore needs two statements, one for the written answer and one for the control, value, dates, and account.